**Briefing for team leads: guidance on adopting Claude Cowork**

This briefing collects points from Anthropic's Claude Cowork Product Guide that bear on how a team starts with Claude Cowork and where it fits beside other Claude products.

**Scope.** The guide positions Claude Cowork as best for file-and-context work across tools. Production code across a repo should go to Claude Code, while quick factual questions and conversational thinking suit Claude.ai, which is lighter weight. Part of this routing is built in, as Claude Cowork will offer to launch a Claude Code session on detecting a coding task.

**First use.** Trivial demos are discouraged. The guide's advice is to begin with a real task, and it tells readers, "You'll learn more from one real task than from five toy ones."

**Prompt quality.** Vague requests carry a cost that the guide puts at a factor of ten. It rates "Write a summary" ten times weaker than "Write a one-page summary for our VP of Product that leads with the recommendation and keeps the background to a single paragraph." The second prompt fixes the length, the reader and what comes first.

**Recurring workflows.** Skills, which the guide describes as pre-written playbooks for common deliverables and team workflows, are recommended for use early and often. The guide says they materially improve output quality. Where a team repeats the same workflow, it suggests considering a custom skill built for that workflow.